Combining Claude Code customizations written by different authors depends on a predictable order when more than one attaches to the same event, meaning an action such as calling a tool or asking for permission. Load order decides it. Whichever function loaded earliest receives the event ahead of the others and is the final one to see its result. This is the rule Anthropic describes for stacking mods, the TypeScript functions that change how Claude Code works.